At the top of a grant-writing assistant's Python code sit two hand-typed constants, one for how much background material Claude can read and one for how long a drafted proposal can be. Nobody remembers where the numbers came from.

The Claude Models API supplies both values live. Retrieving a model with the Python SDK returns an object with two integer fields. `max_input_tokens` is the context window, and `max_tokens` is the maximum number of output tokens. The names look alike, so note that the shorter one concerns output.

```python
m = client.models.retrieve("claude-opus-4-8")
context_window = m.max_input_tokens   # 1000000
output_limit = m.max_tokens           # 128000
```

For Claude Opus 4.8, the Models API reports 1000000 for the context window and 128000 for the output limit. Both fields are typed attributes read with dot notation, since bracket access raises `TypeError`.